**Q: I run our company's agent platform. With MCP events, agents will act while nobody's watching. Does the protocol come with a built-in audit trail, or how do I see what they're subscribed to?**

SEP-3415, the MCP Events extension proposal created 2026-10-05, mandates no specific governance mechanisms, so no audit system is prescribed. It is designed to enable them, though. The client owns all subscription state, which gives you a place to look on your own side. An enterprise agent runtime can audit by inspecting the client SDK's subscription registry to see which subscriptions exist, and by logging all event-triggered actions.